`<static_context>` tags mark off reference material in the Python prompt constants of Anthropic's example Claude customer support agent. `STATIC_GREETINGS_AND_GENERAL` uses them to hold the company description, the products offered, business hours and the customer service number. This shortened version leaves out the description text:

```python
STATIC_GREETINGS_AND_GENERAL = """
<static_context>
Acme Insurance offers the following products:
- Car insurance
- Electric car insurance
- Two-wheeler insurance

Business hours: Monday-Friday, 9 AM - 5 PM EST
Customer service number: 1-800-123-4567
</static_context>
"""
```

Car insurance and electric car insurance details each receive a block of their own in the same format.